An identity administrator at a university upgraded Janssen Project to 2.2.0, expecting staff to reach the library's Model Context Protocol (MCP) server with their campus login. The new flow does not seem to be active.

The likely reason is a default. Janssen Project supports the MCP Enterprise-Managed Authorization extension in both roles since version 2.2.0: it issues ID-JAGs (Identity Assertion JWT Authorization Grants) as the identity provider, and it accepts them as the authorization server that returns access tokens. Both are rated Available, meaning a production release with no pre-release label. The support is off by default, however, and sits behind the `identity_assertion_authz_grant` feature flag, so the administrator has to turn that flag on.

Janssen targets revision 04 of the IETF ID-JAG draft. Other products track different revisions, so the administrator also checks which revision any paired product targets.